**Subagent launches and permission checks**

A call to Claude Code's `Agent` tool launches a subagent without itself prompting for permission. The checks come afterward: as the subagent runs, Claude Code tests each of its own tool calls against your permission rules. Two controls limit what the subagent can reach in the first place. You can narrow the `tools` field in its definition, for example by leaving Bash off the list, or set deny rules in your settings.